At a furniture retailer, different teams use Claude in different places. Marketing staff chat in claude.ai, the operations group works in Cowork, and the developers use Claude Code. Mei, the IT manager, has been asked whether a check on prompts could reach all three groups or only the people in the chat app.

Anthropic's inference hooks cover governed prompts across claude.ai, Cowork, and Claude Code. Inference hooks let an organization's security tools check prompts before they reach Claude: once Claude is pointed at the organization's AI security server, each governed prompt in any of those three products waits for the server's allow or deny verdict. Mei can report that all three teams' products are included, with the conditions that the feature was announced as a beta on August 5, 2026, and is for Enterprise organizations.